**Every Claude login creates a connection record, right? I planned to count them as sign-ins.**

That count would come up short. In the beta for signing in with Claude, a sign-in connection (the lasting link between your OAuth app and a user's Claude account) is created only when two things happen together: the user signs in, and the user approves offline access, which lets your app keep its access. A sign-in that lacks offline access produces no connection at all.

When Anthropic does make a connection, it owns a whole chain of tokens. The ones issued at that sign-in belong to it, and so do the tokens your app receives from every later refresh.